Choosing a GraphQL query for a TRES Finance report with an unfamiliar or ambiguous `entitiesType` comes down to what the report covers. If it concerns accounts or metadata, the default is `internalAccount`; if balances or assets, `organizationBalance`; if transactions, the ledger or cost basis, `transaction`. These fallback choices appear in Step 1b of tres-report-create, the report-generation skill of the TRES Finance plugin for Claude Code.